Priya is building a support chat widget in Python with the Claude Agent SDK. A spinner runs while a reply streams in, and she stops it when the last text block closes. She wants to know which signal she can trust when a reply breaks off halfway.

With partial message streaming on (`include_partial_messages=True`), the SDK yields raw API events wrapped in `StreamEvent` objects. If a stream is cut off mid-message, that message's `message_stop` event still arrives before the turn ends, whereas `content_block_stop` and `message_delta` can be missing ahead of it. Priya should therefore stop the spinner on `message_stop`:

```python
if isinstance(message, StreamEvent):
    if message.event.get("type") == "message_stop":
        spinner_running = False
```

The guarantee holds from Claude Code v2.1.290, which the Python Agent SDK bundles from v0.2.164. Before that Claude Code version, a cut stream could end the turn with no `message_stop`.